Six batches of 50,000 items each, none yet processed, put 300,000 batch requests (the parts of a Message Batch) in the processing queue of Claude's Message Batches API. That total exactly reaches the queue cap of one usage tier, which also allows 2,000 requests per minute and 100,000 batch requests per batch. The tier with those three numbers is the Build tier, and its batch limits are shared by every model the organization uses.